**Q: Starting a fresh pod for every conversation sounds slow. How does the Agent SDK hosting cookbook's Kubernetes tier avoid making each new user wait?**

It keeps a standby pool. According to the Claude Agent SDK hosting cookbook in anthropics/claude-cookbooks, pods take 10–30 seconds to start, which covers the image pull plus the container boot. The gateway, the service that manages agent pods, therefore pre-warms a configurable number of standby pods. A new session claims one of them instantly instead of waiting for a start-up, and the pool replenishes in the background after a pod is claimed. The number of warm pods is set by `STANDBY_POOL_SIZE` in the `agent-config` ConfigMap.